**`max_tokens` and thinking**

`max_tokens` in a Claude Messages API request covers more than the visible answer: thinking, the reasoning Claude does first, counts toward it too. The value must therefore leave room for both the thinking and the answer. For example, a Python SDK request to `claude-opus-5-6` can pair `thinking={"type": "adaptive"}` with `max_tokens=16000`.